Priya leads a support team and wants a summary page of the week's tickets waiting for her every Monday, with nobody approving anything at dawn. A Claude Code cloud scheduled task (formerly a routine, in research preview) fits, because it runs a saved prompt in the cloud and can publish an artifact, a page that Claude creates.

A run that starts a new session on Anthropic's cloud begins in auto mode unless auto mode is unavailable. In auto mode, a classifier model allows or blocks actions that would otherwise wait for approval. Once the classifier allows the publish, Claude publishes the artifact without asking Priya. She is still asked first in some cases, for example when the publish matches an ask rule.

The new artifact starts private, so Priya has to share it before her team can open it. The artifact rules for Accept edits mode don't apply in auto mode.